**Updating scripts that hand `ant` a credential**

Scripts for `ant`, the Claude API CLI, have three ways to supply a key in version 2.0.0: export `ANTHROPIC_API_KEY`, use `--api-key-stdin`, or run `ant auth login`. An authentication token has two: `ANTHROPIC_AUTH_TOKEN` or `--auth-token-stdin`. Flag values are no longer accepted in this release for API version `2026-10-21`, since shell history and process listings reveal them.

```bash
# Fails in 2.0.0: flag provided but not defined
ant --api-key "$KEY" models list
```

The removed flags, which warned of deprecation from v1.27.0 onward, are `--api-key` and `--auth-token`.